Priya leads evaluation at a market-research startup. Her home-built search agent scores well below the DeepSearchQA number Anthropic published, and her manager suspects the published figure can't be reached from outside.

It can be reached on the public Messages API. The Claude Cookbook notebook "Reproduce Claude's agentic search benchmark scores in the Messages API" (published June 25, 2026) builds a Python harness whose configuration, run over the full DeepSearchQA-900 and BrowseComp-1266 question sets, reproduces the model-card scores. Harness configuration is a common reason third-party evaluations come in lower.

The notebook sets `MODEL = "claude-sonnet-5-5"` and needs Python 3.11+, `anthropic >= 0.111.0`, and an API key with access to the `web_search`, `web_fetch` and `code_execution` server tools. Its live cells run only three demo questions. A full 900-question run costs a few hundred dollars and takes a couple of hours at moderate concurrency.